To learn when Anthropic's program for early-stage founders reopens to applicants, a founder can subscribe to the Claude Startup newsletter, which also delivers product news, playbooks, and founder stories. The newsletter matters because applications are paused: demand ran far above what Anthropic had expected, and the current cohort has no room left. Anthropic gives this account on the program page for Claude Startups.